**Q: I run training for our team and have very few hours. Do I need to drill people on giving Claude examples and telling it what tone to use?**

Probably not heavily. Anthropic's AI Fluency Index groups these under Description skills, the ways people shape what Claude gives them, and found that they appear to grow organically and non-linearly with time and exposure. Users who have been around longer provide examples more often, set interaction style more deliberately and communicate tone expectations more clearly. People who keep using Claude tend to find these skills on their own. With limited hours, simply exposing your team to different types of Description that they can practice with Claude should prove fruitful. Put your concentrated teaching into Discernment, the evaluation of Claude's output, which does not grow with tenure.